**I've shipped plenty of custom tools and always set `strict: true`. Why won't the browser tool take it?**

The browser use tool isn't a custom tool definition. `browser_toolset_20260801` is an Anthropic-defined client toolset: a single `tools` entry that gives Claude a group of member tools, which your application executes. Several familiar options aren't supported on client toolsets, and the Claude API answers each of these with `invalid_request_error`:

- `strict: true`
- `name`
- `input_examples`
- `defer_loading` on the entry itself (it is accepted inside a member's `configs` value)
- a code execution caller in `allowed_callers`
- the `fine-grained-tool-streaming-2025-05-14` beta header on the request

The basic entry needs only its type:

```json
{ "type": "browser_toolset_20260801" }
```